`anthropic-ai/sdk` is the PHP package for calling Claude in Microsoft Foundry, installed with Composer alongside Guzzle 7:

```bash
composer require "anthropic-ai/sdk" "guzzlehttp/guzzle:^7"
```

The Ruby gem is `anthropic`:

```bash
bundle add anthropic
```

For Microsoft Entra ID authentication, the Ruby client is given a token provider. The provider that Anthropic shows for Ruby draws its tokens from the Azure CLI, so using that particular provider means installing the Azure CLI.